**Forum thread: "My autocomplete prototype on Claude Fable 5.2 feels sluggish"**

**Original post:** I built a short-reply suggestion feature on the Claude API with `claude-fable-5-2`. Replies take longer than I'd like. On an earlier model I capped thinking with `budget_tokens`. What's the equivalent here?

**Accepted answer:** Three things are in play.

First, `budget_tokens` belongs to extended thinking, the manual mode on earlier models. Claude Fable 5.2 uses adaptive thinking, in which the model decides how much to think. It is always on and can't be turned off. Your control is the effort parameter, which steers that decision.

Second, look at the default you inherited. On the Claude API, Claude Fable 5.2 defaults to `high` effort. It's the only one of these four models that does:

| Model | Default effort | Comparative latency | Input / output per million tokens |
| :-- | :-- | :-- | :-- |
| Claude Fable 5.2 | `high` | Moderate | $8 / $40 |
| Claude Opus 5.6 | `medium` | Moderate | $4 / $20 |
| Claude Sonnet 5.6 | `medium` | Fast | $2 / $10 |
| Claude Haiku 5.5 | `medium` | Fastest | From $0.10 / $0.50 |

Thinking effort is one of three factors in real latency, along with prompt length and output length, so adjust effort and trim your prompt.

Third, consider the model itself. The latency column is a relative ranking within the current lineup, so measure on your own traffic. Claude Opus 5.6 shares the Moderate rating. Claude Sonnet 5.6 and Claude Haiku 5.5 rank faster, and both cost less.

**Follow-up:** Does every Claude model take effort?

**Reply:** No. A model listed without a default effort value doesn't support the parameter.